The `scribe` skill is a reference file in the partner-built Zoom plugin for Claude, kept in the GitHub repository anthropics/knowledge-work-plugins. It covers Zoom AI Services Scribe, Zoom's service for turning uploaded or stored media into text. Under its high-level scenarios the skill lists five uses: transcribing a clip on demand, batch transcription of stored archives, webhook-driven ETL (extract, transform, load) pipelines, re-transcribing Zoom recordings once they have been exported, and offline compliance or QA workflows.